Marcus, a financial analyst, uploaded his month-end checklist to Claude as a custom skill, a packaged workflow that Claude follows. A teammate asks for a copy, but Marcus finds no button for handing it over.

The "Share" button for skills shows up only when the organization has at least one sharing toggle enabled. There are two: Skill sharing, and the toggle for sharing with groups, which is limited to Enterprise plans. An organization owner enables them by going to Organization settings > Skills, so Marcus needs to ask the owner to switch one on.

Skill sharing is already on by default for Team plans and for Enterprise plans with no skills preference set. It starts off in organizations with HIPAA readiness or other regulated configurations. Group sharing starts off. Where custom roles are in use, Marcus's role also needs the Share skills with groups capability.